**Our research agent has a wrapper that nags the model for a status line every few tool calls, because long runs feel silent otherwise. Is that wrapper still mandatory on Claude Opus 4.8?**

Probably not, so test a run without it. Claude Opus 4.8 keeps the user informed over long agentic traces (extended sequences of reasoning and tool calls) with updates that come more regularly and are of higher quality. Scaffolding that forces interim messages, such as the instruction "After every 3 tool calls, summarize progress", is worth trying to remove. Drop it, then read what Claude Opus 4.8 reports on its own. If the length or contents don't suit your research product, write out in the prompt what an update should look like and give examples.